A brewery supply shop's developer stares at an empty file. He wants Claude to handle wholesale order summaries the way his staff does, but he can't tell which details an AI agent would need spelled out and which it could do without.

He can ask Claude. On Claude Platform, reusable guidance like this is written as an Agent Skill, with instructions in a `SKILL.md` file that Claude loads when relevant, and the most effective way to develop one involves Claude itself. Two abilities of Claude models explain why: they can write effective instructions for agents, and they can identify what information an agent needs. In practice he works with one instance (Claude A) to design and refine the order-summary instructions, then hands the Skill to a different instance (Claude B), which tests it on real orders.